**How bad targets surface in an MCP Inspector load scenario**

An MCP server can serve resource URIs and prompts that it never lists, so the MCP Inspector doesn't verify them ahead of a `--load-scenario` run. A wrong `uri` or `prompt` is visible only in the results, counted under the `errors` of the step that used it. A wrong `tool` is caught earlier: tools are verified before timing begins, and a missing one ends the run with exit code `5` and the error `tool_not_found`.